Grant writers use an agent that Oskar built, and one of them ticks two boxes when Claude asks which sections to include. Oskar's code holds both choices, but each question has a single slot for its answer.

The Claude Agent SDK accepts two forms for that slot. Claude asks through the `AskUserQuestion` tool, and the application replies with an `answers` object keyed by question text. For a question whose `multiSelect` field is `true`, the value can be an array of the selected labels, as in this Python entry:

```python
"Which sections should I include?": ["Introduction", "Conclusion"],
```

It can also be the labels joined with `", "`, as in this TypeScript entry:

```typescript
"Which sections should I include?": "Introduction, Conclusion"
```

Oskar picks whichever is closer to his data. If he joins the labels, the separator is a comma followed by a space.